**Q: I gave my mod's button a hotkey, but in the Claude Code terminal nobody can tell which key it is. It only shows `[ Add one ]`. Is there a way to display it?**

That's how the default button draws. In the terminal, a bracketed `Button` appears as `[ Add one ]` and doesn't show its hotkey. A button with `plain: true` does show it: one labeled `One` with `hotkey: '1'` draws as `1: One`.

You have two fixes. Either set `plain: true` so the terminal prints the key in front of the label, or keep the brackets and name the key in the label text yourself. Both let a terminal user see what to press.